**`OfFile` in `anthropic.BetaSessionNewParamsResourceUnion` (Go SDK, beta)**

`OfFile` is the union variant that marks a session resource as a file. When a Claude Managed Agents session is created in Go, `Resources` holds a slice of `anthropic.BetaSessionNewParamsResourceUnion` values, and a file entry sets `OfFile` to a pointer to `anthropic.BetaManagedAgentsFileResourceParams`. Inside that struct, `FileID` names the uploaded file and `MountPath` gives the path at which it is mounted.

```go
Resources: []anthropic.BetaSessionNewParamsResourceUnion{{
    OfFile: &anthropic.BetaManagedAgentsFileResourceParams{
        FileID:    file.ID,
        MountPath: anthropic.String("/data.csv"),
    },
}},
```